**What extra S3 actions let someone look at a Transcript's version history?**

Hi all! Our lead reviewer wants to compare a file in our Enterprise Frontier Safeguards bucket with how it looked before. Is ordinary read access enough for that?

**Answer:** Ordinary read access isn't enough. In an EFS (beta) customer-owned Amazon S3 bucket, reading a file's earlier versions takes two more actions in the reviewer's IAM policy: `s3:GetObjectVersion` and `s3:ListBucketVersions`. They come on top of the read permissions, which are `s3:GetObject`, `s3:ListBucket` with an `s3:prefix` condition, and `kms:Decrypt` on the key. Apply the same limits to the two new actions, so that they cover only `transcripts/`, `review-cases/`, `review-responses/`, `review-summaries/`, and `review-notices/`.